**I went looking for a separate server download for the Claude apps gateway and got confused. Is it its own product, and how does it stay in step with the Claude Code client?**

Anthropic builds the Claude apps gateway and ships it inside the same `claude` binary that developers already install, so the Claude Code CLI binary is what you download to deploy it. Anthropic points to three results of building the gateway and the client together. The `/login` flow is gateway-aware. The client applies managed settings, meaning the policy an administrator defines on the server, automatically at sign-in. And policy is enforced consistently on every request.